**Q: If a customer pays for requests through Linked billing instead of handing us their API key, whose rate limits and data terms govern those requests? I figured the payer's.**

Yours govern them, even though the customer pays. When you move a customer from their own Claude API key to Linked billing (part of the Claude Platform OAuth beta), their requests start running in your organization, under your rate limits and your data terms.

Arrangements on the customer's side don't apply to those requests. That covers their zero data retention, their business associate agreement (BAA), their customer-managed encryption keys (CMEK), and their IP allowlist. Weigh this change before you make the move.